A ticketing site uses the Claude API to summarize event listings. Most summaries arrive promptly, but during big on-sale mornings a few take far longer. The developer's logs show those requests received 429 errors and were retried.

Here the slow tail comes from the client and the rate limit. A request that hits a rate limit and then retries adds that delay to the user's wait, and such retries can become the slowest tasks in the system.

Two checks address it. First, compare the SDK client's timeout and retry settings with the latency target, so the time a call may spend waiting and retrying fits what the product can tolerate. Second, keep rate-limit headroom, meaning traffic stays far enough below the limits that 429 retries don't become the latency tail.